`WorkPoller` is the TypeScript SDK class that polls for work on a Claude Managed Agents self-hosted environment, where the agent's tools execute on infrastructure you control. It comes from `@anthropic-ai/sdk/helpers/beta/environments`, and its constructor takes one object holding `client`, `environmentId`, `environmentKey` and `autoStop`. An orchestrator uses it to start a fresh container for each yielded work item, setting `autoStop` to `false` when that container makes the stop call.

```typescript
import { WorkPoller } from "@anthropic-ai/sdk/helpers/beta/environments";

const poller = new WorkPoller({
  client,
  environmentId,
  environmentKey,
  autoStop: false,
});
```